The team behind a podcast show-notes generator runs several Claude models, including Claude Opus 5.5. Its lead keeps a handwritten list of how long each one should stay usable, and she needs dependable dates to schedule upgrade work for next year.

Claude Platform's "Model deprecations" page replaces that list. It gives the lifecycle status and retirement commitments for every Claude model, so she can check all of her models at https://platform.claude.com/docs/en/about-claude/model-deprecations.

Claude Opus 5.5 shows what those two facts look like. Its status is Active (legacy): it is still available, and Claude Opus 5.6 is the current Opus model. It was released on September 22, 2026, and its retirement comes not sooner than September 22, 2027. That date is the earliest possible retirement. Anthropic suggests considering a move to Claude Opus 5.6 and provides a migration guide describing what changes.